**Q: Say the connection drops halfway through `GET /work-item`. I was told it's a one-shot read, so is that session stuck?**

A: The read isn't one-shot. `cma-dispatcher` (anthropics/anthropic-cli) counts a CMA work item as collected only once the response has been written to the connection. If the write fails, the dispatcher keeps the item for the sandbox pod's retry.

Asking again after a successful call works too. The same pod, identified by its verified credential, receives the same work item until the dispatcher closes it, which happens when the pod's `worker` container exits or the pod is gone. A 410 response tells the pod that its item is closed and that it must not expect another.